One line per clean leave, and alerts only where action is required: that is the output rule for the employee leave check in Anthropic's employment-legal plugin, part of the anthropics/claude-for-legal repository. The aim is for the attorney to learn what to do and the reason for doing it, rather than to scan a status board of every open leave. The skill built on this rule is `leave-tracker`.